A podcast network has two recurring jobs, one that drafts show notes and one that tallies listener mail. Both have gone quiet, and the developer wants to know whether they share a cause.

Both jobs are scheduled deployments in self-hosted Claude Managed Agents, which start sessions on a schedule. When one stops starting sessions, check its runs for an error, because the fix depends on its state.

The show-notes job turns out to be archived. The server archives a scheduled deployment when its agent is archived, so the developer creates another scheduled deployment that uses an active agent.

The listener-mail job is still active, and its runs report an error. An active scheduled deployment stays on its schedule, but each run fails until that error is fixed. The developer corrects what the runs report and has no need to replace the job.